**Q: We keep copying the same local into every repo's Claude Approvals policy file. Can we define it once for the whole organization?**

Yes. A local is a named definition that a policy file refers to as `"@name"`, and repositories can share one through the organization policy. Define the local in the organization's policy file, the `.claude/approvals.yml` in your config repository, and merge that change first. After it's merged, write `"@name"` in each repository's policy file that needs it.

Removal goes in the opposite order. Take the `"@name"` references out of the repositories' policy files before you delete the shared local. If you delete it while references remain, Claude Approvals refuses those policy files.